By analogy with its working "attach" button, a developer at a furniture workshop wrote a "remove cut list" button in PHP that passes the conversation's ID first and the uploaded file's ID second. Both choices are mistaken.

The session resource methods of Claude Managed Agents (beta) order their arguments differently in the PHP SDK. A resource is an item attached to a session, such as a file. `add()` and `list()` take the session ID as the first positional argument. `delete()` begins with the resource ID and receives the session as the named argument `sessionID:`.

```php
$resource = $client->beta->sessions->resources->add($session->id, type: 'file', fileID: $file->id);
$listed = $client->beta->sessions->resources->list($session->id);
$client->beta->sessions->resources->delete($resource->id, sessionID: $session->id);
```

The ID to detach with is `$resource->id`, the `sesrsc_` value that `add()` returned, so the workshop's button needs to keep that value from the moment of attaching.